A grant-writing assistant runs two organizations on the Claude API, and only one creates user profiles. A developer blocked on an unsigned no-retention agreement needs to know whom to ask and where to send them.

The agreement is Claude Platform's **Platform Zero Data Retention terms**, required to get Anthropic's list for checking which of the company's customers qualify for zero data retention (ZDR). An admin of the organization that creates the user profiles accepts them under **Programs** in the Verification Portal. For a Claude API organization, the admin signs in at https://portal.anthropic.com/programs/platform-terms and selects the organization. A company using Amazon Bedrock starts in AWS instead. The admin should first read how to separate eligible traffic, since accepting too early can give ZDR to ineligible customers.